**Teammate can't get to compliance key creation in claude.ai. Role problem or setup problem?**

*I delegated the Compliance Access Key to someone on my team, and they say the options aren't there. How do we narrow it down?*

It can be either, so check both. In claude.ai, the organization's primary owner or an organization owner can create a Compliance Access Key. When the **API** page under **Organization settings** isn't visible, or the compliance scopes are unavailable while creating a key, there are two possible causes: the person's role cannot create these keys, or the Compliance API hasn't been enabled for the organization.

Confirm your teammate's role first. If they are an owner, go back to enablement, which for Claude Enterprise happens at the parent organization level and cascades to linked organizations.